Devon moved a sequencing-cleanup routine from the standalone Claude Science app into Claude, and it seemed to do nothing. Once he got it going, one setup step failed.

The first problem is a switch. Specialists and custom skills arrive in Claude turned off if they were off in the app, or if they had restrictions there that can't carry over. He can turn them on in Plugins or Customize, whichever his sidebar shows.

The second comes from tooling. Moved Specialists and custom skills keep their instructions, but a step that relied on a tool only the app had, such as its environment manager, may not run in Claude. He doesn't have to abandon the routine: when a step doesn't run, he can ask Claude for another way to do it.